**Q: What info do I get per conversation when I list them with the Agent SDK? Wondering whether it's enough to draw a sidebar row.**

It is meant for exactly that. In the Python Claude Agent SDK (v0.1.51 or later), `list_sessions()` returns one `SDKSessionInfo` object per session. Each carries a display summary, the last-modified timestamp, the git branch, the working directory, and any custom title or tag that has been set.

```python
from claude_agent_sdk import list_sessions

for s in list_sessions(directory=DEMO_DIR):
    print(s.session_id[:8], s.summary, s.git_branch or "-", s.tag or "-")
```

`DEMO_DIR` stands for your project directory. The `or "-"` fallback fills the column for sessions with no branch or tag.